Do something with the request, pass it along, do something with the response, then return a response: any function with that layout has the shape of Anthropic SDK middleware. The passing-along step is a call to the next handler, the parameter that carries the request onward toward the HTTP client. Statements above that call execute outbound, and statements below it execute on the return trip. The returned value is either what the next handler gave back or a replacement for it. The Python form:

```python
def announce(request: APIRequest, call_next: CallNext) -> APIResponse[Any]:
    print(request.url)
    response = call_next(request)
    print(response.status_code)
    return response
```